An administrator on Claude for Enterprise who searches the admin settings for a way to stop Anthropic from retaining Claude Code prompts and responses will not find one. That capability is Zero Data Retention (ZDR), and only Anthropic can turn it on. Buying the standard Enterprise plan does not include it. The route is to ask Anthropic sales or the organization's account team whether the account qualifies, since enablement is handled separately by Anthropic.